# Decision guide: limiting Claude's access to other sessions in Claude Desktop on 3P

Claude Desktop on third-party (3P) gives Claude a search and a list of tasks for reading a user's other chats and tasks. The right control depends on who should decide and whether you use project chats, in which Claude starts threads (tasks of the project) and reads their output. Tool names go in `disabledBuiltinTools`, in the configuration source that applies on the device.

**Off for everyone, project chats not needed.** List `mcp__session_info__list_sessions` and `mcp__session_info__read_transcript`. Together they stop the search and the list of tasks. Either one stops the search, and the second removes project chats.

**Off for everyone, project chats kept.** List `mcp__session_info__conversation_search` instead of those two names.

- In Claude Desktop 20.3155.0 or later, it turns off the search and the list of tasks, and a chat can't open other sessions' live artifacts, designs, and slide decks. A project chat still reads its project's threads.
- In 20.12914.0 or later, a thread can also read its project chat and that chat's other threads.
- Before 20.3155.0, it turns off only the search.

**Each user chooses.** List none of the three names. In Claude Desktop 19.56994.0 or later, a user can turn off **Search and reference chats** under **Settings > Your Claude**, which stops the search and the list of tasks in that user's own chats and tasks. Two things remain available: a thread can read its project chat and that chat's other threads (20.12914.0 or later), and a chat can open and change other sessions' live artifacts, designs, and slide decks (20.3155.0 or later).